Reviewing a pull request at a podcast network, a developer notices that the Terraform block for the editors' Slack channel says nothing about how Claude replies. She has heard that omissions wipe settings and wonders whether to block the merge.

That particular omission is safe. In the Anthropic provider's `anthropic_beta_claude_tag_slack_channel` resource for Claude Tag (beta, Claude Enterprise organizations only), the channel's reply mode, `reply_mode`, keeps its stored value when the configuration leaves it out.

Her review should focus on the five settings that Terraform does clear on omission: `enabled`, `instructions`, `model`, `environment_id`, and `guest_policy`. Once one of those is cleared, the channel inherits it and the stored value is unrecoverable.